**What happens when a subagent's response is interrupted**

When a subagent in Claude Code loses its response midstream, the content of that response decides the next step. A partial response with text and without any tool call leads Claude Code to ask the subagent to carry on. Interactive and non-interactive sessions are treated the same here. After the continuations run out, the subagent's final message is the notice ending in "The response above may be incomplete." That continuation behavior dates from v2.1.257; on older versions, one interruption was enough to produce the notice.